**I have a folder with `sales.xlsx`, `config.json`, `feed.xml`, `notes.md` and `clean.py`. Which of these can go to Claude's code execution tool as they are?**

All five are supported upload types for the code execution tool on the Claude API. Three of them fall under data files, a category that covers CSV, Excel in both .xlsx and .xls form, JSON and XML. That accounts for `sales.xlsx`, `config.json` and `feed.xml`. The other two count as text files, a category that includes .txt, .md, .py and .js among others, which takes care of `notes.md` and `clean.py`. You don't need to export the workbook to CSV or rename the script to .txt first.